**Leads and reporting via the Chatbase connector: what can Claude see?**

Two kinds of data, through the Chatbase MCP server in the Claude marketplace. For leads, Claude can read the leads and customer data that your Chatbase agents collect, so you can follow up in your CRM. For analytics, Claude can see figures per agent on conversations, sentiment, escalations and ratings; the tool list includes `chatbase_get_agent_analytics`. Because permissions are chosen per resource when you sign in with Chatbase, what Claude reads depends on the access you grant.